An email marketing agent has two custom tools. One scans a campaign's links, which takes several minutes, and the other sends the campaign to every subscriber. When the scan blocked the loop, sending could hardly come first. Now the developer plans to acknowledge the scan immediately and deliver its findings later.

That change uses async tools on the Claude API: the scan's first result is a `tool_result` with `"status": "running"`. It also removes the accidental safeguard. While an async call is running, Claude can call a risky tool, such as a deploy, a payment or this bulk send, before an approval or a check has passed.

The application's own code has to enforce the gate. Here, the handler for the send tool should look up the scan's recorded outcome and decline to send until the scan has finished cleanly, whatever order Claude calls the tools in.